On the first day of a prototype for a language-tutoring app, a C# developer wants the smallest proof that her program can send a sentence to Claude and get an answer back.

With the Anthropic C# SDK, that takes two namespaces, a client and a parameters object. `Anthropic` supplies `AnthropicClient`, and `Anthropic.Models.Messages` is imported for the message types. `MessageCreateParams` holds the request: `MaxTokens` sets the token limit, `Messages` lists the conversation, and `Model` chooses the model, here `Model.ClaudeOpus5_6`.

```csharp
using Anthropic;
using Anthropic.Models.Messages;

AnthropicClient client = new();

MessageCreateParams parameters = new()
{
    MaxTokens = 1024,
    Messages = [new UserMessageParam { Content = "Hello, Claude" }],
    Model = Model.ClaudeOpus5_6,
};

var message = await client.Messages.Create(parameters);
```

The call to `client.Messages.Create` is awaited and returns the message. Once the greeting works, she swaps the `Content` string for a learner's practice sentence.